**Worked Example: Stacking Regional Revenue Bars**

The revenue-by-geography chart is mandatory in Task 4 (Chart Generation) of the initiating-coverage skill, part of the equity-research plugin in Anthropic's `anthropics/financial-services` GitHub repository. It stacks four regions with four successive `ax.bar` calls of width 0.6. The `bottom` argument tells matplotlib where a layer starts, and it equals the sum of all the layers beneath.

```python
width = 0.6
x = np.arange(len(years_labels))

p1 = ax.bar(x, north_america, width, label='North America', color='#1f77b4')
p2 = ax.bar(x, europe, width, bottom=north_america,
            label='Europe', color='#ff7f0e')
p3 = ax.bar(x, asia_pacific, width,
            bottom=np.array(north_america) + np.array(europe),
            label='Asia-Pacific', color='#2ca02c')
p4 = ax.bar(x, rest_of_world, width,
            bottom=np.array(north_america) + np.array(europe) + np.array(asia_pacific),
            label='Rest of World', color='#d62728')
```

Take the skill's sample values for 2020, in millions of dollars: North America 150, Europe 80, Asia-Pacific 40 and Rest of World 20. North America starts at zero. Europe starts at 150, Asia-Pacific at 150 + 80 = 230, and Rest of World at 270, so the bar tops out at 290.

Tick labels show which years are projections. The example leaves 2020 through 2024 plain and adds an "E" to 2025E through 2029E, then slants the labels with `ax.set_xticklabels(years_labels, rotation=45, ha='right')`.

Styling matches the skill's revenue-by-product chart, which uses the same four colors. Both have a frameless legend at upper left, hidden top and right spines (the border lines of the plot), and a dashed y-axis grid at `alpha=0.3` that `ax.set_axisbelow(True)` pushes behind the data.

The result is titled "Figure 4 - Revenue by Geography (2020-2029E)" and is saved as `chart_04_revenue_by_geography_stacked_bar.png`.